Prescriptive opening steps are explicit directions for how Claude should begin a fresh context window during a long task. They can fix the working directory, name the state files to read, and require a check before new work starts. Anthropic's guidance for current Claude models, including Claude 4.6 and later models and Claude Haiku 4.5, gives three example lines. In them, `progress.txt` is a freeform notes file and `tests.json` is a structured record of tests.

```text
Call pwd; you can only read and write files in this directory.
Review progress.txt, tests.json, and the git logs.
Manually run through a fundamental integration test before moving on to implementing new features.
```